# After deleting text from the history, remove the thinking yourself

Taking a secret, personal data, or injected text out of a conversation changes the content ahead of Claude's thinking blocks. On a model with preserved thinking, such as `claude-sonnet-5-6`, the Claude API can then reject the request with a 400 saying a block is "bound to a different conversation". Here the right move is to take the thinking out manually. Requests that turn thinking off get the same manual treatment. For both, hand removal replaces the beta setting otherwise used for this error, `prefix_mismatch_behavior` with the value `"drop_block"`.